# Decision Guide: Claude Code 2.1.154–2.1.158 on Bedrock, Vertex or Foundry

Teams that run Claude Code through Amazon Bedrock, Vertex or Microsoft Foundry had a few choices to make with these releases.

**Do you want auto mode?** Auto mode uses a classifier to evaluate Claude's actions. Claude Code 2.1.158 made it available on all three providers, for Opus 4.7 and Opus 4.8. In that release it was an opt-in, so it required this setting:

```bash
export CLAUDE_CODE_ENABLE_AUTO_MODE=1
```

Two earlier changes bear on the decision. In 2.1.154 the auto-mode classifier improved at detecting data exfiltration, especially bulk transfers of repository contents. VS Code users, from that same release, no longer needed the bypass-permissions setting for auto mode to show up in the mode picker.

**Do you need detail in tool telemetry?** If you want `tool_decision` telemetry events to carry `tool_parameters`, meaning bash commands and MCP or skill names, use 2.1.157 or later and set:

```bash
export OTEL_LOG_TOOL_DETAILS=1
```

**Do you run with telemetry disabled?** Two features work in that case as of 2.1.154. Streaming tool execution, which had been behind a feature flag, is always enabled, whether telemetry is off or the provider is Bedrock, Vertex or Foundry. The `←←` shortcut that opens the agents view also works under each of those conditions.

**Is there a streaming flag to wait for?** There is not. From 2.1.154 onward, streaming tool execution is on for everyone.